**How much text fits, and how high a limit can go**

A translation agency's developer, Ines, feeds long manuscripts to Claude. She keeps two numbers per model on a sticky note, one for how much text goes in and one for the ceiling on a request setting, and she no longer trusts either.

The Claude Models API (`GET /v1/models`) reports both for every model. `max_input_tokens` is the maximum input context window size in tokens. `max_tokens` is the maximum value allowed for the `max_tokens` parameter when using that model. Either field can be null.

```bash
curl -s https://api.anthropic.com/v1/models \
    -H 'anthropic-version: 2026-10-21' \
    -H "Authorization: Bearer $ANTHROPIC_API_KEY" \
  | jq '.data[] | {id, max_input_tokens, max_tokens}'
```

Ines sizes manuscript chunks against `max_input_tokens` and caps her request's `max_tokens` at the reported value. Her code checks for null before doing arithmetic on either number.